The `description` field of a skill's SKILL.md file is the skill's primary triggering mechanism, according to the `skill-creator` skill in the anthropics/claude-plugins-official repository. For that reason it should include two things: what the skill does and the specific contexts in which to use it. `skill-creator` adds a placement rule, that all "when to use" information goes in the description and not in the body of SKILL.md.